The LMTY Skills listing in the Claude marketplace says that connecting LMTY provides three things: public company profiles, the competitors that the user tracks, and market history. LMTY Skills is an open-source plugin of AI skills for company and market research, and the listing ties these three kinds of information to making the LMTY connection.